# Two engineers discuss a Claude agent that fills its context window

*An illustrative conversation about a coding agent on the Claude API.*

**Priya:** The migration agent's conversations keep nearing the context window limit. Should I enable context editing or compaction?

**Tomás:** They work differently. Context editing clears specific tool results on the client. Compaction runs on the server: when the conversation approaches the limit, it automatically summarizes the whole thing.

**Priya:** Where does the memory tool come in?

**Tomás:** It pairs with either one. Claude keeps files under `/memories`, our application stores them, and they persist between sessions.

**Priya:** With compaction shrinking the conversation, I don't see why I'd keep files.

**Tomás:** Some details have to outlive summarization, such as which tables are already migrated. Those belong in memory. Compaction holds the active context down with no bookkeeping on our side, and memory preserves what must survive. For a long-running agent, running the two together is worth considering.

**Priya:** This job also spans several days, with a new session each morning.

**Tomás:** Then borrow the handoff from the multisession software development pattern. It centers on a progress log, a memory file tracking what has been done and what comes next. Before a session ends, it writes down what it completed and what remains. The following session starts by reading the memory files.

**Priya:** So Tuesday's session won't crawl the repository again.

**Tomás:** Right. Memory acts as a recovery mechanism there: project state comes back without exploring the code base afresh or retracing Monday's decisions.